A volunteer at a civic watchdog group in Taiwan wants to know who put forward one particular motion, who signed on to it, and how legislators later voted. Paging through long official publications by hand would take days. Twinkle Hub, listed in the Claude marketplace, covers Taiwan's parliamentary record in detail. It includes parliamentary bills, interpellations (formal questions put by legislators), floor votes and attendance. It also offers full-text gazette search, which goes down to the level of a single motion and shows that motion's proposers and co-signers. The volunteer would search the gazette text for the motion's wording to get the names, then turn to the floor votes and attendance records for how legislators voted and who was present.